**What actually happens inside a Claude API request when the token trigger for compaction is hit?**

Four steps run on the server once threshold compaction (beta) is enabled with the `compact_20260112` edit. First, the API detects that input tokens have reached your trigger threshold. Second, it generates a summary of the current conversation. Third, it creates a `compaction` block that holds the summary. Fourth, it continues the response using the compacted context. All of this takes place partway through an ordinary Messages API request. Your own part comes afterward, when you append the response to your messages for the following request.